**`incomplete` vs `error` on a Claude Approvals classifier: what's the difference?**

Both are values that a rule's condition normally reads when the classifier's run ends without an answer. They differ in how the run ended.

- **`incomplete`**: the run ended by itself without a usable answer. Reaching the time or cost limit set under `budget` in `def.yml` is one such case.
- **`error`**: the run failed to start, was broken off, or ran longer than the **Claude Approvals** check waits.

A run stopped by its own `budget` time limit therefore reads `incomplete`, whereas a run that outlasts the check's wait reads `error`. Neither word can be used as a value in a custom classifier's `outputs`. Claude Approvals is in public beta for organizations on Team and Enterprise plans.